Memory stores, vaults, and files you uploaded are not removed when you delete a Claude Managed Agents (beta) session. Each must be deleted separately. Files that the session itself produced follow the opposite rule: they are deleted together with the session. Download any of those output files you want to keep before you delete it.